The `env` block of a Claude Code settings file stores LLM gateway variables so that they persist across sessions and apply to background agents. An LLM gateway is a proxy that an organization runs between Claude Code and the model provider. The block has the same form in `~/.claude/settings.json` and in `.claude/settings.local.json`:

```json
{
  "env": {
    "ANTHROPIC_BASE_URL": "https://llm-gateway.example.com",
    "ANTHROPIC_AUTH_TOKEN": "sk-gateway-key"
  }
}
```

Never put the credential in a project's `.claude/settings.json`. That file is committed to the repository, so everyone who clones it would receive the key.